# Troubleshooting: polling too early, or waiting for a notification that never comes (SEP-1686)

This entry applies to the task design in SEP-1686, a Model Context Protocol (MCP) proposal created 2025-10-20. The proposal is a historical record of the experimental tasks feature in the `2025-11-25` specification and does not reflect later changes. A task wraps a request so that the sender (the requestor) can poll the handler (the receiver) for its state.

## Symptom: `tasks/get` is sent before the task exists

A requestor that polls right after sending its request can get ahead of a receiver that is still creating the task. SEP-1686 resolves this race with `notifications/tasks/created`. A receiver that creates a task MUST send it, and sending it immediately after creation signals that `tasks/get` can now query the task. Start polling when this message arrives:

```json
{
  "jsonrpc": "2.0",
  "method": "notifications/tasks/created",
  "params": {
    "_meta": {
      "modelcontextprotocol.io/related-task": {
        "taskId": "786512e2-9e0d-44bd-8f29-789f320fe840"
      }
    }
  }
}
```

Read the ID from the `modelcontextprotocol.io/related-task` metadata key, since the parameters are otherwise empty.

## Symptom: the notification never arrives

The receiver may not support tasks. Such a receiver ignores the task metadata in the request and sends no `notifications/tasks/created`. The requestor can then fall back to waiting for the response to its original request.

## What to check

Look at what the other party declared during initialization. Servers and clients that support task-augmented requests MUST declare a `tasks` capability at that point. It is organized by request category, and its boolean properties show which request types accept task augmentation.